**The reasoning panel reads too neatly**

A developer building a chess coaching app shows students how Claude reasoned about a position. The reasoning text in each response looks tidy and compact, and she wonders whether Claude really worked through the moves that cleanly.

On the Claude API, thinking is the work that Claude does before it answers, and a response can carry text about that work in a thinking block. That text is a summary. A different model writes it from Claude's full thinking and keeps the key ideas, so it is not the raw thinking itself.

For the coaching app, the summary still conveys the main line of reasoning. The developer should label the panel accurately, for example "Summary of Claude's reasoning," and avoid presenting it as a word-for-word transcript of what Claude thought.